Drafting a new blog post in Agility CMS, updating an existing product or author entry, locating an article, or translating an item of list content are all operations on content items. In the Agility CMS plugin from the Claude marketplace, finding, creating, updating and translating such items is the job of the skill called edit-content.